**Q: How do I record which instrument produced the data in an Allotrope ASM file?**

Use the device system document. The ASM schema overview in the instrument-data-to-allotrope skill, from Anthropic's bio-research plugin, states that every Allotrope Simple Model (ASM) output MUST include it. It carries three things. `equipment serial number` is the serial of the main instrument, and `product manufacturer` is the vendor's name. The third, `device document`, is an array describing the instrument's sub-components, such as probes and pods. The device system document is one of two metadata documents the overview requires; the other is the data system document, which records filenames, the converter and the instrument software.